A shared repository worries the lead of a brewery's batch notes assistant: dozens of Claude API settings are about to be tried, and she wants none of them landing in the history unreviewed. A measured latency search, the staged comparison of many speed changes on an eval, keeps trial settings in the test runner or behind a flag for as long as it runs. Edits begin only after a result is chosen, and only for that result's changes. They are made one change at a time and left uncommitted. Should she be away, each change arrives as its own patch file. Either way, a commit happens only on her word. The report and the timing code come with an offer to commit them, and "don't commit" is one of the options.